**Q: Why is the customer notification tied into the NCR in the claude-for-manufacturing plugin rather than handled as a separate task, and how long do we typically have?**

The plugin's nonconformance report (NCR) contract chains the draft straight off containment so that nobody has to remember it separately, under time pressure, against a contractual window. It states that missing that window is a bigger problem than the defect. The boolean `notification_drafted` is required when either `escape_occurred` (parts at or past a customer) or `escape_possible` (customer location unchecked, shipment plausible) is true. The `notification_deadline` field, a timestamp with zone or null, records the contractual clock, which the contract says is often 24–48 hours.